The finance lead at a bike-rental company wants to know where the cost of its new route-suggestion assistant will show up, so she can put it in the right line of the monthly budget. The assistant calls Claude in Microsoft Foundry, and she has been waiting for a separate invoice that never came.

No separate invoice is needed, because Claude in Microsoft Foundry bills through the Azure Marketplace. The charges land on the company's existing Azure bill. Usage is counted in a unit called the Claude Consumption Unit, abbreviated CCU. Metering happens hourly, and invoicing happens monthly in arrears, which means each bill covers usage that has already taken place. For her budget, the assistant's activity in one month appears afterward on the monthly Azure invoice, denominated in CCUs.